**Giving dispatched Claude Code sessions a plugin or MCP server**

To make a plugin, an MCP server, an extra directory, or a settings override available in the background sessions you dispatch, supply the configuration flag when you open the screen you dispatch from. Claude Code hands all such flags to those sessions, and the screen also uses `--plugin-dir`, `--settings`, and `--setting-sources` for itself. The flags are the same ones `claude` takes. That screen is agent view, currently a research preview, and its command is `claude agents`:

```bash
claude agents --plugin-dir <path>
```